`client.Beta.Sessions.Events.StreamEvents` is the method in the Anthropic Go SDK that opens a live server-sent events (SSE) feed for one Claude Managed Agents session. It sits under the client's `Beta` namespace and takes a context, the session ID and an `anthropic.BetaSessionEventStreamParams` value, which can be left empty. Defer a call to `Close` on the returned stream right after opening it.

```go
stream := client.Beta.Sessions.Events.StreamEvents(ctx, session.ID, anthropic.BetaSessionEventStreamParams{})
defer stream.Close()
```